**Rejected and required practice for DCF inputs: a comparison**

The dcf-model skill in Anthropic's financial-services repository tells Claude how to build discounted cash flow (DCF) models in Excel. Four of its rules govern how inputs and assumptions are marked, documented, arranged and applied. A hardcoded input is a value typed into a cell, as opposed to one calculated by a formula.

| Topic | Rejected | Required |
|---|---|---|
| Font color | All text is black, only fills differ, or blue and black are mixed up. | Hardcoded inputs are blue, formulas are black and sheet links are green. |
| Cell comments | Comments are postponed, "TODO: add source" stands in for them, or blue inputs stay undocumented. | Each hardcoded value gets its comment when it is created. |
| Scenario layout | Each assumption has one row with Bear, Base and Bull columns. | Bear, Base and Bull have separate blocks, with assumptions running horizontally across projection years. |
| Operating expenses | `=E33*0.15` bases S&M on gross profit in E33. | `=E29*0.15` bases S&M on revenue in E29. |

The first two rules work together for an auditor. Color shows which cells are inputs, and the comment shows where each input came from. Wrong colors make inputs and formulas indistinguishable, which the skill says makes auditing impossible. Absent comments leave the data's origin unverifiable, so the model is not audit-ready and time is wasted repairing it. Both lapses also fail the requirements of the xlsx skill, which dcf-model relies on for spreadsheet operations.

The layout rule serves the review of scenario logic: a column-per-scenario table hides how assumptions progress across years within one case, whereas a block presents them as a cohesive set. Behind the expense rule is the skill's statement that operating expenses scale with revenue, so a gross-profit base yields unrealistic margin progression.